**I started something in a Claude Code cloud session. Can I continue it in my local terminal?**

You can, using `/teleport` or its short form `/tp`. The command pulls a cloud session into the terminal where you run it. It first opens a picker, in which you choose the session you want, and then it loads that conversation.

```
/tp
```

Note the account condition: `/teleport` requires a claude.ai subscription. As with any Claude Code command, type it at the very start of your message, since commands are recognized only in that position.